**A conversation about shortcuts in a sign-in-with-Claude integration**

Two engineers maintain a web product that supports signing in with Claude, a Beta Service whose endpoints, parameters, and behavior can change. Their OAuth app is a confidential client, so its back end authenticates with client assertions, which are short-lived JWTs issued by their identity provider, AWS.

Tomas proposed starting over. "We're relaunching under a new brand. I'd register a fresh app in the Claude Console and retire the old one."

Ines objected that the user identifier, `sub`, is tied to the app. A new app would receive a different `sub` for every returning person, and those people could end up with second accounts. Sign-in should stay on one production app for the life of the integration.

"Then let me loosen the **Subject pattern**," Tomas said. "If it matches every workload we run, we won't have to edit it when services move."

She explained what the pattern does. It is matched against the `sub` claim of the back end's own token, and `auth.claude.com` accepts any token from the identity provider that fits. A wide pattern would admit tokens from their reporting jobs as readily as from the sign-in service. The rules should be as narrow as the back end allows, whether written as a pattern or as claim conditions under **Advanced match options**.

His last idea was a day-long assertion, to fetch tokens less often. Ines pointed out that the lifetime can't exceed the issuer's maximum, 1 hour by default. She also wanted it kept short for its own sake, because whoever intercepts a client assertion can use it up to the moment it expires.